General availability of the redesigned MCP inspection tools is planned for the end of Q2, according to the charter of the Model Context Protocol community's Inspector V2 Working Group. That release is meant to include three published tools together: one for the browser, one for the command line and one terminal UI. The charter calls this set the new Inspector family (Web, CLI, TUI), and the same deadline applies to deprecating the existing Inspector.